**Briefing: Turquoise Health data in Claude**

*What it is.* The Claude Marketplace carries a plugin named Turquoise, listed at https://claude.com/marketplace/plugins/turquoise with an "Add to Claude" link. Connecting it lets a user explore healthcare pricing data from Turquoise Health through Claude. The listing calls that data proprietary.

*What it is for.* The marketplace listing presents the plugin as useful in four situations. A user may want to benchmark reimbursement rates, which are the amounts that providers are paid for care. Another may need to size a market. A third may want to understand what a payer, meaning an insurer or other organization that pays for care, pays in a given geography. The fourth situation is a comparison of rates across providers and plans.

*What it supplies.* Six tools, or callable functions, come with Turquoise. Five are named for rate analysis: `analyze_medical_rates`, `analyze_drug_rates`, `analyze_professional_rates`, `analyze_lab_rates` and `analyze_devices_rates`. The other is `explore_knowledge_graph`, the only one of the six whose name does not end in "rates".

*Points to remember.* The plugin's name is Turquoise, and the company whose data it reaches is Turquoise Health. The tool count is six, split by name into one exploration tool and five analysis tools. The four uses (benchmarking, market sizing, payer payments by geography, and comparison across providers and plans) are claims made in the plugin's Claude Marketplace listing.